"I picked the option that says allow, so why was my prompt stopped?" A developer at a board-game publisher expected his vetting server's rejections to be advisory after that choice, yet a designer was just blocked in Claude.

The setting belongs to Inference hooks, through which a Claude Enterprise organization's AI security server returns allow or deny verdicts. **Allow the request** and **Block the request** are **Mode** values that decide what happens when the server is unreachable or verdicts time out. They don't soften a verdict that arrives. While **Enforce verdicts** is on, a deny blocks the request under either of those modes.

Turning **Enforce verdicts** off ends the blocking, but then the server is never contacted and nothing is inspected. To keep receiving traffic while denials block nothing, he needs **Enforce verdicts** on with **Mode** set to **Shadow mode**.